The bash and zsh forms of `ant @completion` write completion scripts for the `ant` CLI, the Claude API's command-line tool, to different locations.

For bash:

```bash
ant @completion bash > /etc/bash_completion.d/ant
```

For zsh:

```bash
ant @completion zsh > "${fpath[1]}/_ant"
```

Zsh has one more step afterward: either restart the shell or run `autoload -U compinit && compinit`.